An IT helpdesk assistant on Claude Platform on AWS diagnoses tricky network faults, then answers trivial questions in the same thread. Its developer would like lighter handling for the trivial part and is comparing Claude Mythos 5.2 with Claude Sonnet 5.6.

Per-message effort does the job. Appending a `role: "system"` message with empty `content` and `output_config.effort` set to `low` changes the level for later turns while preserving the cached prefix. The Messages API request must include the `mid-conversation-output-config-2026-07-01` beta header.

Claude Platform on AWS offers this beta on eight models: Claude Fable 5.2, Claude Fable 5.1, Claude Opus 5.6, Claude Opus 5.5, Claude Opus 5, Claude Sonnet 5.6, Claude Sonnet 5.5 and Claude Haiku 5.5. Neither Claude Mythos 5.2 nor Claude Mythos 5.1 is listed for the feature on that platform, so Claude Sonnet 5.6 is the candidate that meets the requirement.